**Q: Plenty of our people still haven't brought their old web conversations into Claude Desktop. Short of sending yet another email, can Claude for Government nudge them?**

Yes, with a banner. A Claude for Government administrator can turn on the **Show the Claude for Government Web import banner** switch on the **Config** page, which reminds users to run the import.

The switch is a reminder and doesn't import anything. The Claude for Government Web import is run by each user for their own conversations and projects, once their Claude Desktop is up to date. Administrators can't export users' web app conversations on their behalf, so people should import before they leave the agency.